**Which Python SDK method accepts Claude Skills**

Loading skills into a Claude API request calls for the beta messages method, as of the Claude Cookbook's Skills notebook from October 2025. In the Anthropic Python SDK, `client.beta.messages.create()` takes both `container`, which lists the skills, and `betas`, which lists the beta flags.

```python
response = client.beta.messages.create(
    model="claude-sonnet-4-6",
    max_tokens=4096,
    container={"skills": [{"type": "anthropic", "skill_id": "xlsx", "version": "latest"}]},
    tools=[{"type": "code_execution_20250825", "name": "code_execution"}],
    messages=[
        {
            "role": "user",
            "content": "Create a quarterly sales report Excel file with revenue data and a chart",
        }
    ],
    betas=["code-execution-2025-08-25", "files-api-2025-04-14", "skills-2025-10-02"],
)
```

Dropping `.beta` from the call reaches the regular method, which has no support for `container` and fails with `TypeError: Messages.create() got an unexpected keyword argument 'container'`.